When an admin updates the Claude Approvals policy setting for a GitHub organization, the Claude Compliance API activity feed records the GitHub Enterprise Server configuration separately for the organization and for the repository holding the policy. Each ID is null when its organization or repository is on github.com. The repository's configuration ID is also null whenever `github_repository_id` is null, which means the policy is in the organization's own `claude-config`. The organization's value is `ghe_configuration_id` and the repository's is `repository_ghe_configuration_id`; both are optional fields of `claude_code_approvals_org_policy_updated`, returned by `GET /v1/compliance/activities`.